A geological survey firm built its core-sample analysis chat on the Claude API, using Claude Mythos 5.1 for difficult samples and Claude Sonnet 5.6 for routine ones. Finance now wants it moved to Claude Platform on AWS. Long sessions depend on Claude reusing reasoning from earlier turns, so the developer compares model lists first.

That reuse is governed by preserved thinking, which decides which returned thinking blocks the model can use. Its list for Claude Platform on AWS is the Claude API's list with two models removed: Claude Mythos 5.2 and Claude Mythos 5.1. Seven remain: Claude Fable 5.2, Claude Fable 5.1, Claude Opus 5.6, Claude Opus 5.5, Claude Sonnet 5.6, Claude Sonnet 5.5 and Claude Haiku 5.5. The routine route on Claude Sonnet 5.6 carries over. The Claude Mythos 5.1 route has no listing there, so it needs one of the seven or stays on the Claude API.